A general counsel at a private company spends most of her review time in Excel and does not want a contract grid that loses its formatting on the way to her. The tabular-review skill in Anthropic's corporate-legal plugin (repository anthropics/claude-for-legal) addresses this in its Excel Output Spec.

When Claude in Excel, or the Office agent, is available, the spec tells Claude to build the workbook directly in Excel through the Office agent. It names this the preferred path for three reasons. Formatting is preserved. The reviewer works in their native tool. The cell-comment pattern, in which each data cell carries its supporting quote and location as a comment, is supported natively. The preference holds only when that agent is available; otherwise the spec turns to openpyxl.